**Q: Say Claude Code finds a bottleneck. How would I know the fix helped and didn't break anything?**

According to Anthropic's article "Optimize code performance quickly" (October 6, 2025), once Claude Code, Anthropic's agentic terminal coding tool, identifies bottlenecks, it automatically creates a step-by-step workflow to generate tests, validate improvements and prevent regressions. The article's example prompt is:

```
> Optimize this payment processing function and benchmark results
```

The article says Claude Code identifies inefficient algorithms, suggests optimized implementations, and can write benchmark code to help you measure the performance improvements.